**Sandboxing model code in any language for an MCP host**

Some Model Context Protocol (MCP) hosts do not want to be tied to JavaScript, Python or TypeScript for the scripts a model writes in programmatic tool calling (code mode, where sandboxed code makes the tool calls). Compiling the chosen language to Wasm and executing it under capability-based security removes that limit. For a host application written in Rust, C or Go, the example runtime for this route is Wasmtime. It is not an endorsed choice, and a developer should assess whether it is mature enough for the job.